A smaller gate is easier to review and adopt, which is why Claude is told to resist custom frameworks when closing off unused, default-reachable code. The preferred tools are native to the platform, always on and as small as possible, such as a server rule, a build flag, an option that already exists, or a new off-by-default option for a component that lacks one. Ordering bugs get a direct fix: the configuration check for the input type moves ahead of all parsing and verification. This guidance is from Default Attack Surface Reduction, Stage 1 of the Claude Security plugin's attack-surface-analysis skill.